**Poller settings for a run-until-empty job**

*Just the values, please. Work poller, Claude Managed Agents self-hosted environment, triggered by a webhook. Python and TypeScript.*

| Python | TypeScript |
|---|---|
| `block_ms=None` | `blockMs: null` |
| `reclaim_older_than_ms=2000` | `reclaimOlderThanMs: 2000` |
| `drain=True` | `drain: true` |
| `auto_stop=False` | `autoStop: false` |

Pass them to `client.beta.environments.work.poller(...)` together with the environment ID and environment key. The null block value makes polling non-blocking, and the drain flag ends the loop as soon as the queue is empty. The reclaim setting re-claims items that were leased to a dead worker. Auto-stop is off because the handler that services each item (`handle_item` in Python, `handleItem` in TypeScript) force-stops the item itself.